**Rerouting a turn leaves the prefix intact**

Sending turn five of a Claude API conversation to `claude-opus-5-5` after four turns on `claude-opus-5` alters nothing that preserved thinking treats as history. Provided the earlier conversation is replayed as it was, the prefix check (the test that nothing before a `thinking` block has changed) has no edit to find. The only thing that differs is the request's `model` field, and the conversation record excludes that field. Whether the earlier blocks are usable is settled separately by the model check.